Privacy teams looking for the secondary feed with the best ratio of signal to noise are pointed to a curated RSS stream of global privacy and AI governance news, open without authentication although some items sit behind a paywall. That stream is the IAPP Daily Dashboard at `https://iapp.org/rss/daily-dashboard/`, and the rating belongs to the source catalog of the reg-feed-watcher skill in Anthropic's claude-for-legal regulatory-legal plugin. For state law trackers, reports and privacy commentary, the same catalog names `https://fpf.org/feed/`, a WordPress RSS feed from the Future of Privacy Forum.